**Guardrails while Claude Code implements a change**

A team may want generated classes or a frozen package left untouched, formatting and lint drift stopped before it builds up, and credentials kept from appearing in a diff. It may also have a skill whose policy permits no exceptions. Claude Code handles each of these with hooks in the build phase, which can refuse edits to protected paths, invoke the formatter and linter following file edits, and stand behind a skill's rule.